Will wiping a leaked webhook token from an old snapshot also erase the record of who saved it and when? The maintainer of a brewery's inventory agent wants that record for the post-mortem. The agent runs on Claude Managed Agents with a memory store (public beta, header `agent-memory-2026-07-22`), where every change to a memory leaves an immutable version.

Redacting a version preserves the audit trail. It clears four fields and no others: `content`, `content_sha256`, `content_size_bytes` and `path`. The actor and the timestamps stay, and the version additionally carries `redacted_at` and `redacted_by`. In Python:

```python
client.beta.memory_stores.memory_versions.redact(version_id, memory_store_id=store.id)
```

Because `path` is among the cleared fields, the redacted version no longer shows the file's location. The memory that held the token should be deleted as well, and tokens kept in vault `environment_variable` credentials instead.